# Briefing: routing profile endpoints in Zoom Contact Center

**Subject.** The Routing Profiles tag of the Zoom Contact Center API, as inventoried by the partner-built Zoom plugin in `anthropics/knowledge-work-plugins`. The inventory mirrors the official Zoom API Hub OpenAPI document and is meant for endpoint discovery.

**Size and shape.** The tag holds 10 operations. They divide evenly between two kinds of profile, agent routing profiles and consumer routing profiles. Each kind offers the same five actions: list, create, get, update and delete. Updates use PATCH.

**Agent routing profiles.** The collection path is `/contact_center/agent_routing_profiles`, where GET lists profiles and POST creates one. A single profile is addressed as `/contact_center/agent_routing_profiles/{agentRoutingProfileId}`, which accepts GET (operation ID `getAgentRoutingProfile`), PATCH and DELETE.

**Consumer routing profiles.** The layout repeats with different names. GET and POST on `/contact_center/consumer_routing_profiles` list and create profiles, while GET, PATCH and DELETE on `/contact_center/consumer_routing_profiles/{consumerRoutingProfileId}` read, update and delete one.

```
GET, POST           /contact_center/agent_routing_profiles
GET, PATCH, DELETE  /contact_center/agent_routing_profiles/{agentRoutingProfileId}
GET, POST           /contact_center/consumer_routing_profiles
GET, PATCH, DELETE  /contact_center/consumer_routing_profiles/{consumerRoutingProfileId}
```

**Points to watch.** The two types have separate top-level paths and separate path parameters. Their operation IDs are also styled inconsistently: the agent read is `getAgentRoutingProfile`, whereas the consumer read is `Getaconsumerroutingprofile`. Scope names are defined for each operation, so confirm them on the API Hub operation page before building.